`client.beta.prompt_caching.messages.create` is an outdated way to call prompt caching in the Anthropic Python SDK. Code that uses it can fail with `AttributeError: 'Beta' object has no attribute 'prompt_caching'`, typically after an SDK upgrade or when the code was copied from an old example. Prompt caching, which reuses cached prompt prefixes, is available on `client.messages` with no beta prefix, so the fix is to shorten the call.

Instead of:

```python
client.beta.prompt_caching.messages.create(**params)
```

Use:

```python
client.messages.create(**params)
```